A `thread` parameter on a Claude Messages API request, such as `"thread": {"type": "create"}`, identifies which of two similarly named features is in play. That parameter controls the beta feature that briefly stores a conversation on the server, called message threads. Claude Managed Agents has its own feature named session threads, which is a different thing from message threads.